**Decision guide: escalation and tone in a support agent's system prompt**

In Anthropic's agent-sdk-workshop repository, the customer-support breakout has participants build a tier-1 (first-line) agent that triages tickets, searches a knowledge base (KB), and chooses between resolving a ticket and escalating it. The system prompt is the interesting part to tune, because a support agent succeeds or fails on its escalation judgment. Two settings in that prompt come with contrasting wordings to try. Neither pair has a declared winner; both are experiments.

**When should the agent escalate?**

- "Escalate anything involving Enterprise customers" makes the decision depend on who is asking.
- "only escalate if the KB has no answer" makes it depend on whether a documented fix exists.

Ticket T-1048 is a natural place to compare them. It is an Enterprise SSO (single sign-on) problem that is probably a common misconfiguration, and the customer involved is a churn risk. The first rule escalates it because of the Enterprise customer. The second lets the agent keep it if the knowledge base has an answer.

**How should the agent sound?**

- "Match the customer's energy" lets each customer's manner shape the reply.
- "always professional regardless of customer tone" holds the voice steady across tickets.

For tone calibration, compare an angry ticket with an easy one. T-1050 is an angry billing complaint, while T-1049 is a simple self-serve question, so the two wordings get tested at different ends of the queue.

To choose, write one wording from each pair into the system prompt, run the tickets, then swap a single line and read the differences.